**Sending a request and reading Claude's answer in Rust**

Once a Rust program has a client and a prepared `MessageCreateParams`, two calls remain: one delivers the request, and one extracts the response text. The Anthropic SDK for Rust, a pre-release crate in public beta, handles delivery with the async call `client.messages().create(params)`, which is awaited and yields a message. The reply's text then comes from `message.text()`.

```rust
let client = Client::from_env()?;
let params = MessageCreateParams::new(Model::ClaudeOpus5_6, [MessageParam::user("Hello, Claude")], 1024);
let message = client.messages().create(params).await?;
println!("{}", message.text());
```